**Why do Zoom's docs give the Scribe credentials different names on different pages?**

Zoom's current docs are inconsistent on this point, and the Scribe skill in the partner-built Zoom plugin for Claude (in the anthropics/knowledge-work-plugins repository) records three naming conventions. The AI Services auth page uses `API key` / `API secret`. The Build-platform credentials page uses `SDK key` / `SDK secret`. The quickstart code uses `ZOOM_API_KEY` / `ZOOM_API_SECRET`. Scribe is Zoom's file/storage transcription service under AI Services, so someone integrating it may meet any of these pairs depending on the page in front of them. The skill classes the mismatch as naming drift in Zoom's portal and documentation.